Guessing permission names has eaten a developer's morning. He builds a quote-drafting tool for a moving company on Claude Platform on AWS, and he keeps editing the tool's AWS access policy, trying one plausible string after another.

On Claude Platform on AWS, an IAM policy has to grant the actions that each API capability requires, and those actions are published. The API reference page is `https://platform.claude.com/docs/en/api/claude-platform-on-aws-iam-actions.md`. It gives three things: the IAM action names, the resource ARNs (AWS's identifiers for resources), and policy examples.

The developer lists the capabilities that the quote tool calls, finds the required actions and ARNs for each one, and adapts the matching example into his policy. If the tool later uses another capability, he looks up that capability's actions too. Client setup with `AnthropicAWS` is on a different page, `https://platform.claude.com/docs/en/build-with-claude/claude-platform-on-aws.md`.